To spare two hundred caseworkers some effort, a help desk lead plans to download everyone's old browser conversations with Claude in one batch and hand them out. He searches the admin portal for a bulk download and finds nothing.

No such option exists. Administrators cannot export users' conversations from Claude for Government Web, the retired web app. The route is the Claude for Government Web import, and each user runs it personally after signing in with their work account, once their Claude Desktop is up to date. What the help desk lead can do is prompt people: in the admin portal, he turns on the **Show the Claude for Government Web import banner** switch on the **Config** page to remind caseworkers to run the import. He should also tell them to do so before leaving the agency.